**Design note: coordination in the MCP release process**

*Context.* Before SEP-3398 (accepted 2026-10-14), the Model Context Protocol (MCP) had guidelines for SEPs, its proposals, that covered sponsorship, review, acceptance, and finalization with no link to a recurring release calendar. Separately, the SDK tiering policy called for Tier 1 support ahead of a specification release and left timelines to be agreed per release. Contributors needed to know when priorities would be fixed, when a decision on a proposal was possible, and when implementations were due. Explicit milestones supply those answers.

*Proposals.* Core Maintainers have limited review capacity. Development of proposals is unrestricted by season and goes on all year, while review is scheduled: SEPs of every type pass through the Core Maintainer review window. Each SEP has a sponsor, which is a Working Group or the Core Maintainer group.

*Overlap.* Consecutive cycles share two months. Planning for the next release starts 2 months before the current one ships, and on that release day the planning ends and the next review window opens. Between late January and late March, September planning runs alongside March stabilization. Between late July and late September, planning for the following March runs alongside September stabilization.

*People.* Two release managers coordinate every cycle, one primary and one secondary. The roles rotate, so whoever serves as secondary for one release is the primary for the release after it.